Verification comes before use for a small group of Claude models. An organization has to be verified by one of Anthropic's verification programs, and it starts that process by applying to whichever program matches what it plans to do. The Cyber Verification Program is among those programs. The models behind this requirement are the limited-availability Mythos releases: Claude Mythos 5, Claude Mythos 5.1 and Claude Mythos 5.2.